Minutes before a board meeting, a nonprofit director spots a misspelled donor name on slide three of the deck that Claude built. She starts typing a message asking Claude to correct it.

She can fix it herself. The deck is a Claude artifact, and she and Claude work on the same one, so a small fix like a word or a number can be made by hand. The method depends on the kind of artifact:

- In a deck, doc or design, she clicks into it and types, drags or resizes.
- In a sheet, she clicks a cell and types.
- On a whiteboard, she rearranges what's there.

Claude Docs, Slides and Design are on every plan, including Free. Claude Sheets and Claude Whiteboards are both in beta and need a paid plan.